Requests from Zoom are arriving at a junior developer's server, and she needs to spot the one that says a meeting's live media is ready, then work out where to connect.

The Zoom plugin's AI Integration guide, in Anthropic's knowledge-work-plugins repository, shows a webhook handler for RTMS, Zoom's real-time media access:

```javascript
app.post('/webhook', (req, res) => {
  if (req.body.event === 'meeting.rtms_started') {
    const { server_urls, stream_id, signature } = req.body.payload;

    // Start AI processing pipeline
    aiPipeline.connect({
      url: server_urls[0],
      streamId: stream_id,
      signature: signature
    });
  }
  res.status(200).send();
});
```

The handler checks for the event `meeting.rtms_started`. It reads `server_urls`, `stream_id` and `signature` from `req.body.payload`, and connects the AI pipeline to the first URL, `server_urls[0]`, passing the stream ID and signature along. The HTTP 200 response sits outside the `if` block, so other events receive it too.